**Granting the right on Intune-managed laptops**

A design agency manages its Windows laptops through Intune. Staff see **A Windows security policy is blocking Claude's workspace** in Claude Desktop, and the endpoint administrator, Wen, finds that the Group Policy instructions don't match her tools.

Claude's virtual machine runs under an account in the `NT VIRTUAL MACHINE\Virtual Machines` group, which needs the **Log on as a service** right. With Intune or another MDM (mobile device management) product, Wen adds the group to the `UserRights/LogOnAsService` setting in Microsoft's UserRights Policy CSP. In that setting, she writes the group as its security identifier (SID) with a leading asterisk:

```
*S-1-5-83-0
```

The Windows version matters. Microsoft lists the setting for Windows 11, version 22H2 with KB5053657 and later, and for Windows 11, version 24H2 and later, so Wen compares her laptops against those versions.